When an interactive dashboard goes to paper, a chart should not be cut in two by a page break, and `break-inside: avoid` on `.chart-container` addresses that. The printed version also omits the filter controls through `display: none`, uses a white body background, and sets `max-width: none` on `.dashboard-container`. A `1px solid #dee2e6` border takes the place of each KPI card's shadow. These changes make up the `@media print` rules of `/build-dashboard`, a skill in Anthropic's Data Analyst plugin.

```css
.kpi-card { border: 1px solid #dee2e6; box-shadow: none; }
```